**Reviewing a colleague's change that enables the egress gateway on our self-hosted Claude Managed Agents server. What must be present, and what will we get by default?**

With `egress.gateway_enabled: true`, check for three settings that are required and have no default:

- `egress.gateway_proxy_address`: the `host:port` at which sandboxes reach the gateway's proxy port.
- `egress.ca_cert_file`: the path of the PEM certificate of the gateway's certificate authority.
- `egress.gateway_key_file`: the path of a file holding the key that the gateway presents to the server.

One default deserves a look in review. `egress.gateway_listen` is the address of the server's second listener, which serves only the gateway. Left unset, it is `:8410`, and that address listens on every interface.